**Running a command inside security boundaries**

To place an ordinary command such as `echo`, `curl` or `npm install` inside security boundaries, prefix it with `srt`, the CLI of the Anthropic Sandbox Runtime. When debug logging is wanted, put `--debug` before the wrapped command. When the restrictions should come from a particular settings file, name that file with `--settings` followed by its path.

```bash
srt echo "hello world"
srt --debug curl https://example.com
srt --settings /path/to/srt-settings.json npm install
```